**I turned on extended thinking for Claude Haiku 4.5, but I see no reasoning between tool calls. I read that this is on by default in the Messages API. What am I missing?**

Check for the beta. Reasoning between tool calls is called interleaved thinking, and the on-by-default behavior you read about comes from adaptive thinking. Claude Haiku 4.5 and Claude Opus 4.5 work differently: they interleave only when extended thinking and the interleaved thinking beta are used together. Either one alone is insufficient for these two models.

Keep extended thinking enabled and add the beta header `interleaved-thinking-2025-05-14` to your Messages API requests. Be aware that extended thinking is deprecated. On the Claude API, Claude Haiku 5.5 has interleaved thinking available without a beta.